**Q: For Claude Code managed settings, I figured the RBAC group default was just another entry under `rbacGroups` with some special ID. Is that how the Anthropic TypeScript SDK does it?**

No, the default for RBAC (role-based access control) groups is a separate beta resource, `rbacGroupDefault`, and its methods take no ID argument.

```ts
const { rbacGroupDefault } = client.beta.organization.claudeCode.managedSettings;

const current = await rbacGroupDefault.retrieve({ ...params });
const changed = await rbacGroupDefault.update({ ...params });
```

`retrieve` reads the default with GET /v1/organizations/claude_code/managed_settings/rbac_group_default, and `update` changes it with a POST to the same path. Both return `BetaClaudeCodeRBACGroupDefaultManagedSettings`, and `params` stands for the request parameters. The write method here is `update`, whereas a single group under `rbacGroups` is written with `set`.